The pptx skill, defined in `skills/pptx/SKILL.md` in Anthropic's GitHub repository anthropics/skills, includes a four-command procedure for converting a presentation into individual slide images. Claude uses the images for visual inspection of the deck. The commands run in this order:

```bash
python scripts/office/soffice.py --headless --convert-to pdf output.pptx
rm -f slide-*.jpg
pdftoppm -jpeg -r 150 output.pdf slide
ls -1 "$PWD"/slide-*.jpg
```

Script paths such as `scripts/office/soffice.py` are relative to the skill's directory.